**`/respond` in Anthropic's Legal Productivity Plugin**

`/respond` produces a templated reply to a common inquiry. Part of Anthropic's Legal Productivity Plugin, it draws on the templates that the legal team has configured and takes the type of inquiry as its argument:

```
/respond [inquiry-type]
```

The supported inquiry types include data subject request, discovery hold, vendor question and NDA (non-disclosure agreement) request. A team can also define custom categories of its own and use them with the command.